The Claude Security plugin for Claude Code works on Linux, macOS, and Windows. It needs Python 3.9 or later, and that interpreter has to be reachable on your `PATH` under the name `python3`. Confirm the version from your shell:

```bash
python3 --version
```

The plugin's tooling relies only on the Python standard library.